Searching for a switch that declares her `import_contacts` tool slow, a CRM developer finds none. Small imports finish quickly and large ones take minutes, and she wants `claude-opus-5-6` to stay responsive during the large ones.

Async tools on the Claude Messages API have no such switch: nothing in a tool's definition marks it as async. The application decides for each call whether to answer with a running result (a `tool_result` with `status: "running"`) and send the outcome later. Three possible policies are to answer every call of a slow tool that way, to do so only if the tool hasn't finished after a few seconds, or to let Claude choose through a tool input of the developer's own, such as `run_in_background`:

```json
{ "type": "tool_use", "id": "toolu_01", "name": "import_contacts", "input": { "run_in_background": true } }
```

Her own code reads that input. Any request that contains a running result needs the `wait_20261101` wait tool in `tools`.